Adding a host to a roster agent's allow-list gains nothing in a multiagent Claude Managed Agents session if the coordinator's allow-list lacks that host. Only hosts permitted by every allow-list on the path to the thread (the roster agent's, each caller's and the coordinator's current one) are reachable, and a host in any `blocked_domains` on that path is out. A roster list should therefore be a subset of the coordinator's `allowed_domains`. With no overlap at all, the tool is still offered and its description informs the model, but each call ends in `url_not_allowed`.